**Reference card: sending and reading data that has no typed method**

The Anthropic Java SDK is typed around the documented Claude API, which makes ordinary calls convenient. It can also work with parts of the API that are undocumented or that the SDK does not support yet. Which method to call depends on the direction of the data and where it sits in the HTTP exchange.

| Direction | Location | Method |
|---|---|---|
| Request | Header | `putAdditionalHeader` |
| Request | Query string | `putAdditionalQueryParam` |
| Request | Body | `putAdditionalBodyProperty` |
| Response | Undocumented properties | `_additionalProperties()` |

Suppose an endpoint accepts a body field for which your SDK version has no builder method. You set it with `putAdditionalBodyProperty`. If the reply then includes a property that the response class does not model, `_additionalProperties()` is the way to reach it.

This flexibility is connected to how the SDK stores fields. It represents a field as `JsonField<T>` where you might expect a plain `T`, and the wrapper serves three purposes:

- It permits use of undocumented API functionality.
- It lets the SDK validate an API response against the expected shape lazily.
- It records whether a value was absent or was explicitly null, which are two different states.

The third purpose matters when you inspect a response closely. A property that the API omitted and a property that the API sent as null can both be represented, each as itself.